`list_agents` and `send_to_agent` are the delegation tools that a coordinator's thread receives in a Claude Managed Agents multiagent session (beta). A thread is an agent's context-isolated event stream, and the roster is the set of agents the coordinator may delegate to. With `list_agents` the coordinator sees that roster. With `send_to_agent` it gives a member a task or sends it a message. Both tools are provided automatically, so there is no orchestration code to write.